`client.userProfiles.retrieve()` in the TypeScript SDK calls `GET /v1/user_profiles/{id}` on the Claude API. The Python equivalent is `client.user_profiles.retrieve()`, Go has `client.UserProfiles.Get()`, and the CLI command is `ant user-profiles retrieve`. A handler for user profile events (organization webhooks beta, delivery not live) makes this call with the event's `data.id` and acts on the state it gets back, since events might be late or out of order. A `404` means the profile was deleted.